Dynamic Client Registration, which gives Model Context Protocol (MCP) clients OAuth client IDs without user interaction and is deprecated as of protocol version `2026-07-28`, can fail because of redirect URI constraints when the authorization server implements OpenID Connect (OIDC). MCP clients MUST be prepared to handle these registration failures. When a registration request is rejected, the client SHOULD surface a meaningful error to the user or developer.